A Mac user who wants the Option key in a Claude Code shortcut can write `opt`, `option`, `alt` or `meta`, and those same four words select Alt on Windows and Linux. For Control, the keybindings file takes either `control` or `ctrl`, while Shift has the single spelling `shift`. The Command key on macOS, the Windows key on Windows and the Super key on Linux share another set of aliases: `command`, `cmd`, `win` and `super`. Bindings that use this last set are detected only in terminals that report the Super modifier.